A litigator advises a company that received software distributed by Anthropic. The client is thinking of answering a lawsuit with a counterclaim that some contributed code infringes its patent, and asks what it might lose by doing so.

If the code came in under the claude-code-playground Individual Contributor License Agreement (CLA) v2.2, Section 3 applies. When any entity institutes patent litigation against the contributor or any other entity, alleging that the contribution or the Work it went into constitutes direct or contributory patent infringement, the patent licenses granted to that entity under the agreement for that contribution or Work terminate. "Work" means products owned or managed by Anthropic, PBC. A cross-claim or counterclaim in a lawsuit counts as litigation, and termination takes effect as of the date the litigation is filed.